An auditor who needs to fill in a report row for a Slack channel missing from every list can take the values from that channel's workspace, read with inherited values. This works because the missing channel has nothing stored at its own level and follows the workspace. The Claude Tag API, a beta that only Claude Enterprise organizations can call, lists a channel only when it is set up. Channels shared across Enterprise Grid workspaces need extra care, since Claude might use only the organization-wide Slack defaults there.